**Two requests about a smoother first connection**

The product manager of a scheduling app brings her developer two complaints about its remote MCP server, which people use in Claude as a connector. A large customer's IT administrator wants employees connected without each of them clicking through an approval page. Separately, newcomers who have no account with the app drop out when they are asked to log in.

Each complaint has its own Claude connector option:

- **Enterprise Managed Auth** connects an organization's users without a consent screen. This is also called auto-connect, and it answers the administrator's request.
- **Adding Claude as a sign-in option** lets people sign up with their Claude account while they connect, which serves the newcomers.

Both differ from lazy authentication, which leaves some tools open and asks for sign-in only when Claude reaches a tool that needs the user's account.